The Lucid plugin for Claude, listed in the Claude marketplace, includes six skills:

- `creating-lucid-skills`
- `find-and-use-lucid-templates`
- `lucid`
- `lucid-audit-artifacts`
- `lucid-create-flowchart`
- `lucid-diagram-bpmn`

Each skill is a named component of the plugin with its own description of the task it handles. Together they support the plugin's stated purpose, which is creating diagrams, flowcharts, process maps and whiteboards that a team can edit in Lucidchart and Lucidspark.